Between shoots, a wedding photographer named Lena has little patience for forms and menus. She would rather type a sentence than click through screens to record a new inquiry, draw up paperwork or bill a couple after the event.

Bonsai, a business tool for freelancers, solopreneurs and consultants, has a plugin in the Claude marketplace for this way of working. After she connects Bonsai to Claude, Lena can run client work by asking in ordinary language, from first lead to final invoice. Bonsai's listing pitches the benefit as "Less admin, more time for paid work." Its sample requests show the span: "Add a $12,000 deal for Acme" near the start of a relationship, "Log 2 hours on the Acme project" during the work, and "Invoice Acme for 10 hours at $150" at the end.